**Stopping an agent from pressing "Place order"**

Nadia's agent checks stock levels on a wholesaler's website for her bakery supply business. She worries that one stray click could buy a pallet of flour, and she hoped to block only the clicks that purchase something.

The Anthropic Python SDK's browser toolset offers the `confirm` callback, asked before every call, but it cannot make that distinction. It sees the member (the browser action), its input and the tab's URL, not what a click does. Gating therefore works by member and by site.

Her `confirm` should ask a person for `javascript_exec` and `file_upload` everywhere. On sites where purchases, messages or accepting terms can happen, such as the wholesaler's, it should also ask for clicks, `type`, `key` and `form_input`. The callback reads `context.member` and `context.tab_url` to decide, and it returns `True` for members that Nadia does not gate.